**Avoiding duplicate accounts when moving Claude to a new identity provider**

Duplicate accounts are provisioned for users of a Claude or Claude Console organization when their email address in a new identity provider (IdP) differs from the one the old IdP used. Only an exact match prevents this. Before switching, an administrator should compare every user's address across the two providers. The value to compare is the SSO and SCIM email attribute, which is used for single sign-on and for SCIM user provisioning.